`bundles().domains()`, under `client.beta().organization().claude_tag()` in the Anthropic Rust SDK, has three beta methods for a single domain of a Claude Tag bundle. They share the path `/v1/organizations/claude_tag/bundles/{bundle_id}/domains/{domain_id}`. `retrieve(DomainRetrieveParams)` uses `GET`, `update(DomainUpdateParams)` uses `POST`, and both return `BetaClaudeTagBundleDomain`. `delete(DomainDeleteParams)` uses `DELETE`, and awaiting it returns `BetaClaudeTagDeletedBundleDomain`.

```rust
// params is a DomainRetrieveParams
// awaiting returns BetaClaudeTagBundleDomain
client.beta().organization().claude_tag().bundles().domains().retrieve(params).await
```